**Writing a switch on the grading `result`: what cases do I need?**

I want it exhaustive. And when the grader asks for changes, must I resubmit anything? This is Claude Managed Agents.

**Answer:** On a `span.outcome_evaluation_end` event, `result` takes one of five values: `satisfied`, `needs_revision`, `max_iterations_reached`, `failed` or `interrupted`. The value indicates what happens next for the outcome, the rubric-graded goal you gave the session. After `satisfied`, the session transitions to `idle`. After `needs_revision`, the agent starts a new iteration cycle on its own, so that case can simply keep listening. Write handlers for the remaining three as well, since a session can run out of iterations, have a rubric that doesn't apply, or be interrupted. The feature is in beta.